# The MCP Release milestone

Release is the final milestone of the Model Context Protocol (MCP) release cycle, at 0 months on a schedule that counts down from planning 8 months earlier. Four things are published on the release date: the specification itself, the release notes, implementation and migration guidance, and an SDK readiness summary. MCP releases come every six months, generally on the last Tuesday of March and September.